**A transaction is blocking the self-hosted Claude Managed Agents migration and we can't wait it out. How do I find and end it?**

Take the `pid` from the migration log line that reports the lock wait, and run:

```sql
SELECT pg_terminate_backend(<pid>);
```

Some log lines carry no `pid`. In that case, find the waiting migration's row in `pg_stat_activity` and get the blocker's ID from `pg_blocking_pids(pid)` on that row.

Ending the transaction discards its uncommitted work, which is why letting it finish is preferred when possible. After you terminate it, wait for the migration's Kubernetes Job to finish or fail, and then run `helm upgrade` again.